A grant-writing service is moving its agent from the Messages API to Claude Managed Agents. The old version showed a one-line note for each step, and the developer searches the agent's configuration for somewhere to paste the same setting. No such place exists. Those notes were progress updates, the short messages that Claude writes between tool calls, and their display setting (`thinking.display` set to `"updates"`, with the `thinking-display-updates-2026-08-18` beta) is available only on the Messages API, where it is in beta. A Managed Agents agent has no `thinking` field, so it has no display setting either. In Managed Agents, the way to follow what an agent is doing is session events, so the service should rebuild its step-by-step view on those.